**Worked Example: One Weather Question, With and Without Tool Use**

Consider an assistant built on Claude, and a user who asks: "What's the weather in San Francisco, California?"

**First run: no tools.** Claude has nothing current to work from. It must say something like "I'm sorry, but I don't have access to up-to-date weather information." The user wanted live conditions and leaves disappointed.

**Second run: tool use enabled.** Tool use is the pattern in which Claude asks the application for outside data before answering. The same question now plays out in four moves.

*The application opens.* It sends the question, and the prompt also describes how weather data can be retrieved.

*Claude makes a tool request.* After analyzing the question, Claude concludes that more information is required. It asks for exactly that information: weather data for San Francisco, California.

*The server looks it up.* The application's server contacts a weather API and receives the real-time conditions for that location.

*Claude writes the final response.* The application forwards the conditions to Claude. Working from the original question and the newly retrieved data, Claude generates a complete reply that is accurate and current.

**Comparing the runs.** The user's wording was identical both times. What differed was Claude's access to information. In the second run it received data that was not available during its training, so the answer reflected the most up-to-date conditions the weather API could provide. The two inputs to the final response each played a part: the question determined what to say, and the retrieved data supplied the current facts.